**Q: Steps to create a Console Admin API key? Also, can I look the secret up again later?**

With the admin role in a Claude Console organization, do this:

1. Sign in to the Claude Console and open the Admin keys page at `platform.claude.com/keys/admin-keys`.
2. Click **Create admin key**.
3. Give the key a name and select a key expiration.
4. Click **Add**.
5. Copy the secret that appears and put it in your secrets manager.

The secret begins with `sk-ant-admin01-`. As for looking it up later, you can't view it in full again: the complete value is displayed a single time, at creation. Have your secrets manager ready before you click **Add**.